**Sending Claude Desktop's model requests through a company gateway**

Nadia runs IT for a logistics firm that already routes model traffic through its own gateway. She wants staff to use Claude Desktop with that gateway answering the requests.

Claude Desktop on 3P, the app's third-party mode, fits this. The managed-configuration key `inferenceProvider`, shown in the app as "Inference provider", selects the inference backend, meaning the service that runs the model requests. Setting the key also activates third-party mode. It is an enum, available since version 1.2581.0.

Nadia sets `inferenceProvider` to `gateway`. The key accepts exactly one of eight values: `gateway`, `anthropic`, `anthropicAws`, `bedrock`, `mantle`, `vertex`, `anthropicGoogleCloud` or `foundry`. It belongs to the Connection category and also works with the Admin Console.